**Q: I've always treated the workspace spend limit as airtight. If it's set, nothing on Claude Platform can spend past it, Managed Agents included. Correct?**

There is one exception. A workspace spend limit is the final backstop on a whole Claude Platform workspace, but on the Default Workspace it can miss some usage, such as Claude Managed Agents sessions. The organization's spend limit is the control that covers that usage, so anyone who runs Managed Agents sessions in the Default Workspace should rely on the organization limit for them.

The workspace limit is also not a savings tool. It caps the damage from overspending and leaves the cost per task unchanged. For a hard dollar stop on an individual Managed Agents session, use a session budget.